A wealth manager reads chat replies on a small screen and dislikes having a document recited back to him after it has been written. The `/alts-brief` skill in Anthropic's Claude for Financial Advisors plugin follows what it calls the Summary-First Convention. After writing the file, Claude opens the chat with the same Executive Summary that opens the brief, using the same sentences, and then closes. The position table and the flags stay in the file, since the advisor can read them there. The close is one short set with nothing between its parts. It holds two to four directions to go deeper, the format question (whether he would like the brief converted to .docx or .pdf), and the "For the advisor" questions from the file, asked again.